**Quality clauses in a supplier quote request**

Claude for Manufacturing is a plugin in the GitHub repository anthropics/claude-plugins-official. Its supplier-quote-request skill includes a reference file, quality-clauses.md, which defines quality clauses as the requirements a supplier must meet to be allowed to ship a part. The file treats the clauses as part of the price: a supplier that quotes without them is quoting a different job. For that reason it places them in the quote request rather than in the purchase order that follows.

Nine clauses appear in the list. They are certification, material certification, first article inspection, PPAP submission (PPAP is the automotive production-part approval package), certificate of conformance, right of access, change notification, record retention and lot traceability.

Three of them concern evidence about the parts themselves. Under material certification, the supplier provides mill certs traceable to the heat or lot. Under first article inspection, it submits a full dimensional report on the first production part before it runs the balance. Under a certificate of conformance, it ships with a signed statement of conformance per lot.

Four others govern how the supplier conducts itself. Right of access means permitting audits by the plant, by the plant's customer and by the regulator. Change notification means giving notice before a change of process, sub-tier supplier or location. Record retention means holding records for a stated period. Lot traceability means maintaining lot identity through the supplier's process, and the file notes that this is what makes the plant's own lot traceability possible.